The Descript plugin for Claude, a video and podcast editor in the Claude marketplace, publishes a list of its tools. Among them are these editing, import and export tools:

```
prompt_project_agent
transcribe_audio_video
import_media
import_drive_media
import-claude-motion-from-url
create_social_clips
publish_project
export_transcript
export_timeline
```

One name, `import-claude-motion-from-url`, uses hyphens, while the others use underscores.